**String, list or object? Value shapes in Managed Agents Python calls**

Several fields in Claude Managed Agents calls (Python SDK, `client.beta`) hold a list or a typed object where a bare string might be expected. These are the shapes to memorize.

*An instruction to a session.* Both `events` and the message's `content` are lists:

```python
client.beta.sessions.events.send(
    session_id=session.id,
    events=[{"type": "user.message",
             "content": [{"type": "text", "text": "Review the auth module"}]}],
)
```

*An outcome,* meaning a deliverable graded against a rubric. The same method sends a `user.define_outcome` event instead of the message, never alongside it. Its `description` is a plain string saying what to produce, such as "Write a competitor-pricing report as report.md". Its `rubric` is an object, `{"type": "text", "content": <string>}`, holding the grading criteria. Notice that `content` is a string here but a list in `user.message`. `max_iterations` is a number, as in `"max_iterations": 5`; it defaults to 3 when absent and cannot exceed 20.

*A repository,* given as a `github_repository` item in the session's `resources` list. Three values are strings: `url` for the repository, `mount_path` for the mount location (`/workspace/repo`, for example) and `authorization_token` for the GitHub token from `os.environ["GITHUB_TOKEN"]`. The branch is an object: `"checkout": {"type": "branch", "name": "main"}`.

*A tool you define,* placed in the agent's `tools` list:

```python
{
    "type": "custom",
    "name": "run_tests",
    "description": "Run the test suite",
    "input_schema": {
        "type": "object",
        "properties": {
            "test_path": {"type": "string", "description": "Path to test file"}
        },
        "required": ["test_path"],
    },
    "permission_policy": {"type": "auto"},
}
```

Here `input_schema` and `permission_policy` are objects, and `required` is a list of property names.